**Getting more varied brainstorming from Claude**

*My product-name generator on the Claude Messages API needs wilder ideas. The old trick was turning `temperature` up. What value should I use?*

None. Leave `temperature` out of the request, along with `top_p` and `top_k`, and put what you want into the prompt. Here is a Python SDK request that does so:

```python
import anthropic

message = anthropic.Anthropic().messages.create(
    model="claude-opus-5-6",
    max_tokens=1024,
    messages=[{"role": "user", "content": "Suggest ten unusual names for a bike shop, each in a very different style."}],
)
print(message)
```

Sending those parameters also risks failure. API version `2026-10-21` and later reject any of them with a 400 error on all models, and on earlier versions, Claude 4.7 and later models and Claude Mythos Preview can reject them too.